A backend developer named Tomás delegates log analysis to a custom subagent, a helper agent that Claude Code runs apart from the main conversation. The subagent reads huge amounts of output, and Tomás would like it to condense its history sooner than his main conversation does, without changing when the main conversation does so.

The setting that fits is `autoCompactWindow`. Claude Code 2.1.296, released October 9, 2026, added it for subagents so that one can auto-compact earlier than the main conversation's window. It is accepted in two places: the subagent's frontmatter, and agent definitions passed with the `--agents` flag. Tomás keeps his log analyst in an agent file, so he adds `autoCompactWindow` to that file's frontmatter. A teammate who defines agents on the command line sets it in the `--agents` definition. Running `claude --version` shows whether the installed version is 2.1.296 or later.